The answer that a user reads in a chat window may be only part of what Claude sent back. A reply can also carry the thinking that Claude did before answering. The Claude API delivers these parts as separate pieces, known as blocks. Of the common kinds, the one holding the answer is the text block, and the one holding the earlier thinking is the thinking block.